AI Fluency for Scientists (beta) is a course on Claude Academy. It is a structured program that teaches scientists how to approach their work in an AI-fluent way. The course is made up of 40 lessons, and working through it takes about 3 hours. Finishing it does not earn a completion badge, and the course carries a beta label.